**Call order for an Electron app that joins a Zoom meeting**

To run a Zoom meeting from start to finish, an Electron app moves through these actions in order:

1. `initSDK`
2. `authWithJwt`
3. create/get meeting service
4. `joinMeeting`/`startMeeting`
5. subscribe callbacks
6. apply controller actions
7. `leaveMeeting`
8. cleanup

These eight entries make up the sequence diagram for Electron Meeting SDK apps in Zoom's partner-built plugin for Claude, found in the Meeting SDK skill's "Lifecycle Workflow" page.